**If I write `messages` above `tools` in my request code, is that how Claude stacks things up for caching? I'm trying to picture the layers.**

Picture the order that Claude prompt caching uses to build its prefixes: `tools`, then `system`, then `messages`. A prefix is the portion of the prompt from its beginning up to a block marked with `cache_control`.

The three levels form a hierarchy in which each rests on what precedes it. Tool definitions are the base, `system` builds on `tools`, and `messages` builds on both. Cache entries are cumulative hashes of that prefix, so a breakpoint placed in `messages` covers your tool definitions and system prompt too, and changing a tool definition alters the hash at that breakpoint.